The lbo-model skill in Anthropic's anthropics/financial-services repository has Claude build an LBO (Leveraged Buyout) model one section at a time. For each one, Claude is to complete it fully, show the user what was built, run its verification checks, and obtain confirmation before starting the next. Building the entire model end-to-end and then presenting it is explicitly ruled out. The skill's reasoning is that later sections depend on earlier ones, so catching a mistake in Sources & Uses after the returns are already built means rework everywhere.